**Validate external key: GET or POST? What's the path?**

It is a POST. In the Claude API's beta organization API, the Validate External Key endpoint is:

```
POST /v1/organizations/external_keys/{external_key_id}/validate
```

Replace `{external_key_id}` with the ID of the External Key that you want to test. On the Anthropic-hosted API, the full URL is `https://api.anthropic.com/v1/organizations/external_keys/{external_key_id}/validate`. Note the underscore in `external_keys` and the trailing `/validate` segment. The request makes Anthropic check the external key config against your KMS (key management service) with an encrypt/decrypt roundtrip, and the response tells you whether that roundtrip succeeded.